**When to add an MCP resource**

An MCP resource suits data that a person should be able to attach to a message, such as an event agenda. When the person already knows which data Claude needs, picking it from a menu in the Claude app or Claude Code is quicker than describing it or pasting it in. A tool that searches agendas is possible too, but Claude would then have to work out which agenda is meant. In Claude Code, Claude can also find and read the resource itself.